A lawyer who wants to look through skills that other practitioners have written for the same practice area needs a way to browse the community registries. Someone who wants the plugin to watch more than its default registry needs a way to add sources. In the legal-builder-hub plugin from the GitHub repository anthropics/claude-for-legal, both needs are met by running `/legal-builder-hub:registry-browser`.